# Decision guide: does the Anthropic SDK for Go fit your project?

Four questions help a team decide whether to adopt this library.

**Is the application written in Go, and does it need the Claude API?** That combination is what the Anthropic SDK for Go exists for: it gives Go applications access to the Claude API. An SDK, or software development kit, is a library that your program imports and calls. The code for this one is kept in the repository anthropics/anthropic-sdk-go.

**Can the project build with Go 1.25 or newer?** Go 1.25 is the minimum that the SDK requires. A project held on an earlier Go release does not meet the requirement and has to move up first.

**Are the license terms acceptable?** The project is licensed under the Apache License, Version 2.0. It changed to that license from the MIT License, and two categories stay under MIT terms: versions released before the change, and third-party contributions merged before the change. A license review should therefore consider both Apache 2.0 and MIT.

**Do you have the right import path?** The repository name alone is not the path. Go code imports the SDK with a trailing `/v2`:

```go
import (
	"github.com/anthropics/anthropic-sdk-go/v2" // imported as anthropic
)
```

After this import, identifiers are qualified with `anthropic`, not `v2`, as in `anthropic.NewClient`.

A Go application on Go 1.25 or later that needs the Claude API and can accept these license terms can adopt the SDK by importing `github.com/anthropics/anthropic-sdk-go/v2`.